Marcus keeps many packages in one repository, each with a folder of the same name. An automated step that he configured in Claude Code used to fire for those folders wherever they sat. After an update, it fires only for the one at the top of his working directory.

Claude Code 2.1.214 changed how hook `if:` conditions match. A single-segment pattern such as `dir/**` matches only `<cwd>/dir`, the folder directly under the current working directory. For matching at any depth, the pattern is written with a leading `**/`:

```
dir/**       matches only <cwd>/dir
**/dir/**    matches at any depth
```

Marcus fixes his hook by rewriting its condition in the second form. His `deny` and `ask` permission rules need no such edit, because the release left their any-depth match as it was.